The application behind a vendor's link is skipped by any company that Anthropic has already approved. That link opens the Verification Portal, Anthropic's site for applying to programs, where Claude customers normally request zero data retention or Enterprise Frontier Safeguards (in beta) for requests through a software vendor's product. An approved company still has two things to do there: it links its organization, and then it continues to the step for finishing setup.